`messages.stream()` on an async client of the Anthropic Python SDK accepts the `model`, `max_tokens` and `messages` arguments exactly as the synchronous Claude API call does. What changes is the code around them: the stream is opened by `async with`, and `stream.text_stream` is read by `async for`. In this example `async_client` is the async client:

```python
async with async_client.messages.stream(
    model="claude-opus-5-6",
    max_tokens=64000,
    messages=[{"role": "user", "content": "Summarize the rules of chess"}]
) as stream:
    async for text in stream.text_stream:
        print(text, end="", flush=True)
```